An Anthropic federation rule for an Azure Kubernetes Service (AKS) workload on Entra Workload Identity evaluates the Microsoft Entra token, never the projected file at `AZURE_FEDERATED_TOKEN_FILE`. To inspect the claims used for Claude API access, fetch the Entra token inside a pod labeled `azure.workload.identity/use: "true"` and decode it. The claim shape is the same as on the managed identity path:

```json
{
  "iss": "https://login.microsoftonline.com/<TENANT_ID>/v2.0",
  "sub": "9f8e7d6c-1a2b-3c4d-5e6f-...",
  "aud": "<APP_ID>",
  "oid": "9f8e7d6c-1a2b-3c4d-5e6f-...",
  "tid": "<TENANT_ID>",
  "azp": "<IDENTITY_CLIENT_ID>",
  "ver": "2.0",
  "exp": 1775527120
}
```